A freight-tracking backend hands the Claude client its own HTTP transport and an event hook that logs request timings. Both were built with `httpx`, and after the move to the `anthropic` Python SDK 1.x this wiring breaks.

The cause is the SDK's HTTP layer, which moved in 1.x from `httpx` to its maintained fork `httpx2`. Every HTTP object that is passed to the SDK or received from it has to come from `httpx2`, and that includes custom transports, auth flows and event hooks. The direct fix is to change the import in modules that build or handle those objects:

```python
# 0.x
import httpx
# 1.x
import httpx2
```

Because the backend now imports the package itself, it declares `httpx2>=2.0` in its dependency manifest. Code that uses `httpx` for calls unrelated to the SDK can remain as it is.